Who can carry out a customer-managed encryption key (CMEK) setup on Claude Platform on AWS? It takes someone with authority on both sides, working in an organization that already has CMEK turned on. On the AWS side, that person must be able to make a KMS key and set its policy in the account hosting the organization, which corresponds to `kms:CreateKey` and `kms:PutKeyPolicy`. On the Claude Console side, the required role is **Admin**.